Users of Claude for Small Business, the Anthropic package that connects Claude to tools like Canva, Docusign, and HubSpot, also have a course available to them. It is free, and it is delivered on demand. Announced in the same Claude changelog entry as the package, the course is titled AI Fluency for Small Business.